To give Claude Code users a default model on an LLM gateway deployment, or in any other session that isn't authenticated with the Anthropic API, an admin sets the `model` key in managed settings. That key is an initial selection, not enforcement. Choosing a model in the claude.ai admin console has no effect on these sessions, since the Claude Enterprise organization default model is delivered only to sessions with Anthropic API authentication.